**Troubleshooting: streams that end early with Resumable Messages enabled (beta)**

Resumable Messages is a beta feature of the Claude Messages API that a request can turn on. It involves a resumption token, a value that may appear in the stream's `message_delta` event and that lets a later request resume the stream. Two cases get dedicated handling: running into `max_tokens` or the server timeout, and a failure on a request that sent such a token.

**Symptom: the response is incomplete, but the stream closed with a stop reason.**
The stream may have reached `max_tokens` or the server timeout, both of which end it with a stop reason. Inspect `message_delta`. If the event has a resumption token, resume the stream. Check for the token before relying on it, because resuming is conditional on its presence.

**Symptom: a `timeout_error` arrived where a stop reason was expected.**
The server timeout does not always finish with a stop reason. In some cases it ends in `timeout_error`, so client code should be ready for either outcome.

**Symptom: the request that sent the resumption token failed mid-stream.**
Send that request once more, and use the same token as before.

**Symptom: none of the above matches.**
The general method for interrupted streams is capture-and-resume. On Claude 4.6 and later models, you store the content received ahead of the error, issue a fresh request whose user message includes it and asks the model to continue, and then receive the rest as a stream. Interrupted streams with structured outputs or strict tools are discarded and resent.